**The API answered `a turn-scoped system message supports text blocks only`. All I did was hide a tool in the same message as my reminder. Why is that a problem?**

Tool changes can't be turn-scoped. In the Claude Messages API, a system message with `clear_at: "next_user_message"` (beta header `mid-conversation-system-clear-at-2026-08-21`) stops rendering once a later user message exists, and its `content` may only be a string or `text` blocks. A `tool_removal` block there returns a 400 error, and so does a `tool_addition` block.

Split the message in two. Keep the reminder text in the turn-scoped message, and send the `tool_removal` block in a separate `role: "system"` message that has no `clear_at`. Mid-conversation tool changes are themselves in beta.